A case cited in an AI-assisted clinic memo can come from four kinds of places: a legal research connector, a web search, the model's training data, or the supervising attorney and case file. Each has its own label, in that order: `[Westlaw]`, `[CourtListener]` or the connector's MCP tool name; `[web search — verify]`; `[model knowledge — verify]`; and `[user provided]`. Attaching one to every suggested citation is what the `/legal-clinic:memo` skill requires of Claude under "Source attribution", in the legal-clinic plugin of Anthropic's claude-for-legal GitHub repository.